The API key route to the Claude API consists of creating a key and exporting it:

```bash
export ANTHROPIC_API_KEY="sk-ant-..."
```

The export applies to the current shell session only. Both the Claude SDK and Anthropic's `ant` CLI read `ANTHROPIC_API_KEY` automatically. Using a key does not remove the need to install `ant` if you plan to run CLI examples, such as those for Claude Managed Agents (beta).